Send is a Claude marketplace plugin that publishes HTML created in Claude as a sharable link, and its listing suggests uses for several business roles. Sales teams and sales engineers, it says, can deliver technical presentations, respond to a request for proposal (RFP), write product documentation and quote prices. Founders can develop communications, offering documents and marketing materials. Consultants can document findings, prepare recommendations, create client presentations and draw charts for technical reports.